Every week, data analyst Rafael reruns a cleanup job that relies on files and tools stored on his own workstation. On other days he sits retyping the same question into his terminal to see whether a long process has finished.

Claude Code offers a different tool for each habit. The weekly job suits a Desktop scheduled task, which runs on Rafael's machine with direct access to his local files and tools. That is what sets it apart from a cloud scheduled task, which runs in the cloud instead.

For the repeated checking, he uses the `/loop` command. It repeats a prompt within a Claude Code CLI session and is meant for quick polling.